**Q: I spotted `sensitivityLabels` in a colleague's Claude Desktop config and can't tell what it covers. Only documents, or email too?**

It covers both on recent enough versions. Claude Desktop v5.11492.0 (2026-11-12) documented `sensitivityLabels` as a setting on a Microsoft 365 entry of `managedMcpServers`, the managed configuration key that lists MCP servers. It blocked content carrying the Purview labels that you listed: Outlook email, and Word, Excel, PowerPoint, PDF and MP4 files in OneDrive and SharePoint.

Devices had to be updated first. Versions before 5.1231.0 blocked only files, or nothing at all, so labelled Outlook email was not blocked on those devices.